Two developers on a large project keep changing the same area of code, and much of their week goes to meetings about who is doing what. Their manager wonders whether the size of the group is the real drag.

When Boris Cherny, creator of Claude Code, asked DoorDash co-founder Andy Fang what he had learned about accelerating development with AI, team size was the first thing Fang named. "One thing for sure is smaller teams, is a great accelerant," he said in their "Office Hours with Boris Cherny" conversation.

His reasoning was about ownership. In a smaller team, each person can own a thing or a couple of different domains. People then need less coordination with each other and are less likely to step on a colleague's toes by accident. Following DoorDash's experience, the manager could shrink the group and give each person a clear area.